Two departments at a logistics company both use Claude Desktop on third-party (3P) deployments. One connects through a gateway, the other through Foundry. The administrator, Tomás, never configured how MCP tool definitions load, yet only the gateway group gets them on demand.

The difference comes from the defaults of `toolSearchEnabled` (since version 1.21459.0), the key for tool search, which loads MCP tool definitions only when Claude needs them. Left unset, it behaves like this:

- Gateway: on, unless set to `false`.
- Vertex AI, Bedrock or Bedrock Mantle with a base URL at Amazon's or Google's own host: on. PrivateLink and Private Service Connect names count as Amazon's or Google's.
- Those three providers with any other base URL: off unless set to `true`.
- Foundry: off unless set to `true`.

Tomás adds the key for the Foundry group:

```json
{ "toolSearchEnabled": true }
```